A test that removes a Claude Managed Agents (beta) environment and then asserts on the response status should compare it with 204. That is the status returned by DeleteEnvironment, the operation that deletes an environment by ID. Over HTTP the request is `DELETE /v1/environments/{environment_id}`, sent with the `anthropic-beta: managed-agents-2026-04-01` header. Python and TypeScript applications trigger the same deletion with `client.beta.environments.delete`.